A blank is left in the Kubernetes manifest of a film-subtitle polisher on Azure Kubernetes Service (AKS): the service account annotation needs an ID, and the developer has several on a notepad. For Entra Workload Identity, the route by which these pods use Workload Identity Federation (WIF) to reach the Claude API, the annotation `azure.workload.identity/client-id` takes the Client ID of the user-assigned managed identity:

```bash
az identity show \
  --resource-group <RESOURCE_GROUP> \
  --name claude-inference-identity \
  --query clientId -o tsv
```

The same value can be followed through the setup. The `azure-workload-identity` webhook injects it into the pod as `AZURE_CLIENT_ID`, and the v2.0 token from Microsoft Entra carries it as the `azp` claim (v1.0 tokens use `appid`). It differs from the client ID of the Claude API audience app registration, which appears as `aud`.